**Q: We never entered a labor rate during setup. I believe Claude for Manufacturing stops on the affected lines and tells me how to fix it, and won't keep asking once I've answered. Is that how it's meant to work?**

Yes, that matches the plugin's instructions. When a rate is not set anywhere, the skill is told to block the line, name the missing rate, say which lines it blocks, and name both ways to set it. For the labor rate, you can say "update our labour rate" to record it on the plant's rates page, or you can set the environment variable `MFG_LABOR_RATE`.

The rate is asked for once. On a yes it is saved to the rates page and never asked for again.